**Worked example: a competitor digest through the launch-your-agent interview**

Suppose a founder runs launch-your-agent, Anthropic's Claude Code skill for building on Claude Managed Agents, and asks for a daily competitor digest in Slack that covers the last 14 days. The skill's interview guide maps the request as follows.

*Inputs (Q3).* The question "What does it need to read or know to do this well?" sorts each named input into a primitive. Competitor sites and news are live public information, handled by `web_search` and `web_fetch`, which are already in the toolset. A positioning document that the founder holds is attached as a File to the session or deployment, or pasted into the kickoff that starts the run. Had the founder named their code, it would be a GitHub resource.

*Outputs (Q4).* A Markdown digest takes the default path: it is written to `/mnt/session/outputs/` and fetched through the Files API. A spreadsheet or deck would use the Anthropic skill `xlsx` or `pptx`, and `docx` and `pdf` cover documents and PDFs.

*Delivery.* The Q4 rule is that v0, the first version, never sends, posts, merges or deletes externally, so posting stays human or `always_ask`-gated until the founder trusts the agent. The skill has Claude state that guardrail outright: the agent drafts, and sending arrives later through a connector with an ask-before-send gate. Claude also names the route, meaning the MCP server, the vault credential, and whether it is wireable today or Next direction #1. Slack, like email, needs app creation, OAuth or a webhook, and a vaulted token, so the default is a mock in v0 and real wiring in v1. If the founder wants it now, Claude pulls the latest connector docs and wires it.

*Cadence (Q5).* A daily run with a 14-day lookback would mostly repeat itself. One question settles it immediately: shorten the window, run less often, or add a memory store that tracks what was already reported.